**Phase 7 (Summary) of `/feature-dev`**

Phase 7, Summary, is the last of the seven phases in the `/feature-dev` workflow of Anthropic's Feature Development Plugin. Its goal is to document what was accomplished. The phase marks all todos complete and then summarizes four things: what was built, the key decisions made, the files modified, and suggested next steps. The plugin's example for an OAuth feature opens with the line "Feature Complete: OAuth Authentication" and suggests, among its next steps, adding tests for the OAuth flows.